Halfway through a terminal session in Claude Code, a DevOps engineer named Tomás wonders whether the tool is any use for his containerized services. His habit is to open a browser tab and search, but he can ask in the session he already has open, since Claude Code takes questions about its own capabilities:

```text
can Claude Code work with Docker?
```

The same approach works for a broad overview ("what can Claude Code do?") or for a specific setup question ("how do I create custom skills in Claude Code?"). Inside Claude Code there are two ways to get help. One is typing `/help`, which lists the available commands. The other is writing a "how do I" question at the prompt in everyday language.